**We've been grouping Claude usage reports by model, and I assumed that was the only breakdown on offer. Is there any way to see which key or workspace is eating the tokens?**

There is. In the Usage and Cost Analytics API, `GET /v1/organizations/analytics/usage` accepts other `group_by[]` dimensions besides `model`, including `api_key_id`, `workspace_id`, `service_tier` and `context_window`. For your question, this is the read:

```
GET /v1/organizations/analytics/usage
  group_by[]=api_key_id
```

Swap in `workspace_id` to see usage by workspace, or `service_tier` to see how much goes through the batch tier. One exception applies: a Claude Enterprise organization can't split by API key, workspace or service tier.